Marcus is writing two chat buttons for a sales team. One tags and stars messages, and the other only reads mail to produce a recap. He is unsure whether both should return the same kind of result.

The example actions in the email-agent demo (anthropics/claude-agent-sdk-demos) differ on this point. Actions are one-click operations whose TypeScript handler returns an `ActionResult`. The urgent-support action modifies emails by labeling and starring them, and its result includes `refreshInbox: true` next to its counts:

```typescript
return {
  success: true,
  message: summaryMsg,
  data: {
    totalChecked: emails.length,
    urgentFound: urgentEmails.length,
    vipCount
  },
  refreshInbox: true
};
```

The CEO summary action reads emails without changing them, and its result leaves `refreshInbox` out. Following these examples, Marcus adds the flag to the button that tags and stars, and omits it from the recap.